Rosa wrote a Model Context Protocol (MCP) server for her lab's instrument data. A colleague's client asks for a draft edition of the protocol that Rosa recognizes but decided not to implement. She considered quietly answering anyway, since the version string is familiar.

SEP-2575, an MCP proposal created on 2025-06-18, rules that out. A server that receives a request with a protocol version it does not implement MUST return a JSON-RPC error response. Over HTTP, the status code MUST be `400 Bad Request`. The rule covers versions the server has never heard of and known versions it chose not to support, such as experimental or draft ones.

Rosa therefore checks each request's version against her supported list and returns an `UnsupportedProtocolVersionError` (code `-32022`) for the draft. The SEP is Final and historical, so she verifies details in the current MCP specification.